An office manager at a government ministry keeps the directory of outside contacts that colleagues consult before writing to technology companies. For Anthropic, the maker of Claude, he wants to record which messages belong at which address, since a bare email entry invites misuse. The entry he needs is Anthropic's designated email contact for authorities and regulators, listed in the Claude Help Center article "Point of Contact for Authorities and Regulators." It is reserved for three purposes, which he copies into the directory: government authorities and regulators seeking a point of contact, official requests for information or documentation, and governmental submissions to remove content. He adds a note that anything outside those three purposes uses other mechanisms, including a user's own request to have content removed.